**What does the lua-lsp plugin actually do? I saw it in Anthropic's plugin repo.**

It connects Claude Code to a Lua language server. The plugin lives at `plugins/lua-lsp` in Anthropic's GitHub repository anthropics/claude-plugins-official, and its README describes it as a "Lua language server for Claude Code, providing code intelligence and diagnostics." So its two stated jobs are code intelligence and diagnostics for Lua code. The `/plugins` folder it sits in holds the internal plugins that Anthropic develops and maintains, as distinct from `/external_plugins`, which holds third-party plugins added before submissions moved to claude.ai/directory/manage, along with Anthropic's channel plugins.